**Using the debug log to confirm a Claude Code plugin hook ran**

The Claude Code debug log records each hook that ran along with its exit code, so it can show whether a plugin's hook actually executes. Turn on debug logging, cause the hook's event deliberately, and then open the log. For a `PostToolUse` hook, asking Claude to edit a file triggers the event. This test comes after checking the hook's event name and `matcher` when a hook loads without error but never seems to fire.